The in-house path of `/cold-start-interview`, the setup skill in the litigation-legal plugin of Anthropic's claude-for-legal repository, captures two practice-level items about demand letters. The first is insurance-tender timing: who is notified and when, before a letter is sent. The second is the materiality threshold for matter creation, a dollar amount set by the team. Below that amount the plugin's rule is record only, and above it a matter is created. Tone, time limits, marking and signer are left to be set per matter.